`readOnlyHint` and `destructiveHint` are two annotations on Model Context Protocol (MCP) tools, the actions that an MCP server lets Claude perform. `readOnlyHint` signals that the tool only reads data. `destructiveHint` signals that the tool can modify or delete data. All MCP tools must declare both annotations, not just one of them. Claude and users read these hints to understand what actions a tool can take.